A single `user` message in a Claude Messages API request with async tools may hold both a late result and some text or an image. The late result, a later `tool_result` for a call that already had a running result, has to lead. Placing the message's `tool_result` blocks first and the remaining content behind them is the correction for the same-message case of the 400 error `` `tool_result` blocks must come before other content ``.